A QA engineer, Beth, needs mock data for unit tests of a tool that reports on her company's Anthropic automation identities. So far she has been guessing, with IDs like `user-123` and a type of `bot`, and she wants fixtures that look realistic.

The example response of the Claude API's List Service Accounts endpoint, `GET /v1/organizations/service_accounts`, gives her values to copy. Four of the fields of its sample service account look like this:

```json
{
  "id": "svac_01SDCCSbTxrXDpWc1phhtcfK",
  "name": "ci-deploy-bot",
  "organization_role": "admin",
  "type": "service_account"
}
```

In this example the `id` starts with `svac_`, the `type` is `"service_account"`, the name is `"ci-deploy-bot"` and the role is `"admin"`. Beth places such objects inside the `data` array of her mock. Live calls need an `org:admin`-scoped OAuth access token, not an Admin API key.